`top_k`, `top_p` and `temperature` have no place in a request to Claude Sonnet 5.5 (`claude-sonnet-5-5`). Setting any one of the three returns a 400 error, so a request that sets only `top_k` fails just as one that sets all three does. The fix is to omit these parameters from the request.